**Matching a reader to a tear-sheet type**

A commercial team getting ready for a client meeting falls under Sales / BD, and an internal strategic team weighing an acquisition target falls under Corp Dev. A banker who profiles a company in the context of a transaction is the IB / M&A reader, while a buy-side or sell-side analyst assessing an investment is the Equity Research reader. These four categories are the audiences that S&P Global's tear-sheet skill (anthropics/financial-services) supports when producing a company tear sheet as a Word document.